Model support for fallback credit, the Claude Messages API beta (`fallback-credit-2026-07-01`) that reduces the price of retrying a refused request on another model, spans four families. The Opus entries are `claude-opus-5-6`, `claude-opus-5-5` and `claude-opus-5`. Sonnet has `claude-sonnet-5-6` and `claude-sonnet-5-5`. For Fable, the list holds `claude-fable-5-2`, `claude-fable-5-1` and `claude-fable-5`, while Mythos has `claude-mythos-5-2` and `claude-mythos-5-1`.